To see only the Agent Skills your team uploaded to a Claude Platform workspace, filter by type with `source="custom"`. Leaving the filter off yields everything the workspace can use, pre-built Anthropic Skills included, and `source.type` on each result tells the two kinds apart. Results also carry `id` and `display_name`. The Python SDK method for both cases is `client.skills.list()`:

```python
client = anthropic.Anthropic()

for skill in client.skills.list(source="custom"):
    print(skill.id, skill.display_name, skill.source.type)
```